**First time using this API. What do I look at to know that a plugin's content scan has finished?**

Check `content_scan.status` on the plugin object, which in the Claude Enterprise Plugins API covers the served version (the one members receive). It reads `processing` while the scan runs, `completed` once the scan is done, and `errored` when no result can be reported. If the served version was never scanned, `content_scan` itself is `null`, so test for that first.

One catch applies to versions with several scans. The API reports the newest completed scan whenever one exists, even if a later scan is still `processing` or ended `errored`. A `completed` status therefore doesn't prove that the most recent scan attempt finished.